**Self-test: what Claude Platform sets up without being asked**

Workspaces divide a Claude Platform organization's API usage by project, environment or team. Some workspaces and roles appear with no action from an administrator. Try each question before reading its answer.

**1. A team wants to retire the default workspace. Can it be archived or given a new name?**
No. Every organization has a default workspace, and it cannot be renamed, archived or deleted.

**2. An organization has created 1,000 workspaces and archived 40. Is it at the limit?**
It is not. The default cap is 1,000, and neither archived workspaces nor the default workspace count toward it. An organization that needs more contacts its account team.

**3. Where does a workspace called Claude Code come from?**
Anthropic creates it when a member first signs in to Claude Code with a Claude Console account. It isolates Claude Code's keys, usage and rate limits from other workloads. A key in it belongs to the member who created it and stops working on that member's removal.

**4. How does someone get the Workspace Billing role?**
Only by holding the organization `billing` role, which confers it automatically. Manual assignment is impossible. While the person holds `billing`, they can't be removed from a workspace, and the only available change to their workspace role is an upgrade to Workspace Admin.

**5. Which tool shows what each workspace consumes and costs, and how does the default workspace appear there?**
The Usage and Cost Analytics API. It reports the default workspace's usage and costs under that workspace's own `wrkspc_` ID. The legacy Usage and Cost API differs, showing `null` for the default workspace's `workspace_id`.